**Q: I'm building my first MCP server and I'd love to give the client some hints about how to treat the content I return. Is there a standard place for that?**

The Model Context Protocol (MCP) 2026-07-28 schema has the `Annotations` type for this. It carries optional annotations for the client, which can use them to inform how objects are used or displayed.

```ts
interface Annotations {
  audience?: Role[];
  priority?: number;
  lastModified?: string;
}
```

All three fields are optional, so you can supply any combination. `audience` says who the object or data is intended for, `priority` says how important the data is for operating the server, and `lastModified` gives the moment the resource was last modified as an ISO 8601 string.